**Finding out whether a scheduled run did its job**

The run's transcript is where you see whether Claude completed what the prompt asked, because the recorded outcome reports just the way the session ended. A row with no closing word corresponds to **Succeeded** in the **Status** filter, a row ending in **Error** corresponds to **Failed**, and **Cancelled** reads the same in both places. Those rows make up the **History** list on the detail page of a Claude Code cloud scheduled task, a research preview feature that was previously called a routine.